**Reading or changing basic file information in Zoom Docs**

An app that creates a new Zoom Docs file or modifies a file's metadata will find those APIs under the classic OAuth scope `docs:write:admin` ("Edit basic info of a file"). When the task is only to look, by fetching a file's metadata or listing all of its children, the matching scope is `docs:read:admin` ("Get basic info of the file"). The Zoom plugin for Claude records this split in `classic-scopes.md`, its reference for Zoom's classic scopes.